# How to bring Claude in Slack into a channel shared with another organization

A Slack Connect channel is a Slack channel shared with another organization. The Claude Code 2.1.300 release notes of October 14, 2026 added Claude Tag support for these channels, along with two other changes to Claude in Slack.

1. **Find the right person.** The release gave this decision to an Owner or a Claude Tag admin. Either role could allow Claude in Slack to answer in Slack Connect channels.
2. **Turn it on deliberately.** Slack Connect support shipped off by default, so it takes an action from one of those roles.
3. **Leave existing access bundles alone.** If an admin had attached access bundles to a channel that later became a Slack Connect channel, the bundles kept applying after this release. Removing and re-attaching them was no longer necessary.
4. **Explain approval cards to your team.** For a connector action that needed your approval, Claude began asking rather than refusing. The request arrived in the Slack thread as a private card with two choices, Allow once and Deny. Other people in the thread saw only that Claude was waiting on you.
5. **Set expectations for audio.** The same release added support for Slack voice clips. Claude read the transcript that Slack made of a clip, and this applied when Slack had such a transcript.